**I expected a single `total_tokens` number per developer in the Claude Code Analytics API. Where did it go?**

Token usage is reported per Claude model instead. Every record has a `model_breakdown` array with an entry for each model used. An entry gives the `model` identifier, such as `claude-opus-5`, and four counts under `tokens`: `input`, `output`, and the two cache-related figures `cache_read` and `cache_creation`.

```json
{
  "model": "claude-opus-5-6",
  "tokens": {
    "input": 100000,
    "output": 35000,
    "cache_read": 10000,
    "cache_creation": 5000
  }
}
```

That excerpt leaves out the entry's `estimated_cost` object. If you want, say, a developer's output tokens for the day, sum `tokens.output` over the array's entries and then over all of that developer's records, since one person can have several.